**The shared report skeleton in output-patterns.md**

`output-patterns.md`, a reference of the skill-creator skill in Anthropic's anthropics/financial-services repository, gives two sample report templates, one strict and one flexible. Both use the same headings:

```markdown
# [Analysis Title]

## Executive summary

## Key findings

## Recommendations
```

The difference lies in how much deviation the wording allows. The strict sample says "ALWAYS use this exact template structure:", while the flexible sample says "Here is a sensible default format, but use your best judgment:".